# Keeping Claude's request alive through a connector sign-up

One record ties together the whole flow in which a person signs up with Claude while adding a connector: the saved copy of Claude's request, which is the authorization request that Claude sends to the connector's authorization server. Signing in with Claude is a Beta Service, so details can change during the beta.

The record is created first. The server validates Claude's request as it would any authorization request, generates a new random value, and stores the request and the current time in the browser session under that value. The value travels in the server's pages, which prevents two open tabs from being mixed up.

Saving is the opening stage of a fixed order. The server next chooses what happens first, sends its own sign-in request, signs the person in, shows any sign-up steps, always shows a protected permission screen, and finally completes Claude's request.

The record is needed again when the person comes back from Claude's approval page. The server locates it by the `state` of its own sign-in request and checks the callback's `iss`. It exchanges the code, validates the ID token, and searches for an account, by `sub` first and by email address second; a matching address can require a login first. A person with no account sees the product's privacy policy and its own terms before one is created.

Two things can break the chain at this point. A server that resets the session at login has to move Claude's request into the new session. Time is the other: Claude's request lasts 30 minutes, so sign-up steps for a new account should be short, and they should run in the same browser session.